**Q: I'm new to Zoom's API and I'm reading the webhook sample in the Zoom plugin for Claude. How does it get a token before it calls anything?**

The webhook example in the Zoom plugin (anthropics/knowledge-work-plugins) sends a POST with a null body to Zoom's token URL, using the `account_credentials` grant type and the account ID. It authenticates with an `Authorization: Basic` header, which holds the client ID and client secret joined by a colon and base64-encoded.

```javascript
const credentials = Buffer.from(
  `${process.env.ZOOM_CLIENT_ID}:${process.env.ZOOM_CLIENT_SECRET}`
).toString('base64');

const response = await axios.post(
  `https://zoom.us/oauth/token?grant_type=account_credentials&account_id=${process.env.ZOOM_ACCOUNT_ID}`,
  null,
  { headers: { 'Authorization': `Basic ${credentials}` } }
);

return response.data.access_token;
```

Three environment variables are needed: `ZOOM_CLIENT_ID`, `ZOOM_CLIENT_SECRET` and `ZOOM_ACCOUNT_ID`. The token itself is read from `response.data.access_token`.